Returning from leave, Henrik needs to see what happened on a client engagement and when it began. If the engagement lives in a matter workspace of the privacy-legal plugin from Anthropic's claude-for-legal repository, the place to look is the matter's `history.md`. The matter-workspace skill defines it as an append-only event log with the most recent entry at the top, so Henrik reads downward into the past.

The log starts from a single seeded entry, written when the matter is created:

```markdown
## [YYYY-MM-DD] — Matter opened

Intake completed. Slug: `[slug]`. Status: active.
[Any initial context worth preserving beyond matter.md — e.g., "Opened in response to inbound MSA draft from [counterparty]."]
```

That dated entry notes that intake is completed, gives the slug and active status, and holds any initial context worth keeping beyond matter.md.